# Troubleshooting: `Algorithm Ed25519 not found` when preparing an MCP Registry login

**Symptom.** On macOS, `openssl genpkey -algorithm Ed25519 -out key.pem` fails with `Algorithm Ed25519 not found` while you set up DNS or HTTP authentication for the official MCP Registry (in preview).

**Cause.** The default `openssl` on macOS is LibreSSL, which lacks Ed25519 in `genpkey`. Both methods need OpenSSL 3.0 or later for Ed25519.

**Fix A: stay with Ed25519.** Run `brew install openssl@3` and call the binary by its full path in place of `openssl`: `/opt/homebrew/opt/openssl@3/bin/openssl` on Apple Silicon or `/usr/local/opt/openssl@3/bin/openssl` on Intel. Rerun `genpkey`. For HTTP authentication, write the proof file:

```bash
PUBLIC_KEY="$(openssl pkey -in key.pem -pubout -outform DER | tail -c 32 | base64)"
echo "v=MCPv1; k=ed25519; p=${PUBLIC_KEY}" > mcp-registry-auth
```

For DNS authentication, once your TXT record has propagated, log in with the `mcp-publisher` CLI. `MY_DOMAIN` holds your domain, such as `example.com`.

```bash
PRIVATE_KEY="$(openssl pkey -in key.pem -noout -text | grep -A3 "priv:" | tail -n +2 | tr -d ' :\n')"
mcp-publisher login dns --domain "${MY_DOMAIN}" --private-key "${PRIVATE_KEY}"
```

**Fix B: switch to ECDSA P-384.** This path works on LibreSSL. Generate the key and, for HTTP, the proof file:

```bash
openssl genpkey -algorithm EC -pkeyopt ec_paramgen_curve:secp384r1 -out key.pem
PUBLIC_KEY="$(openssl ec -in key.pem -text -noout -conv_form compressed | grep -A4 "pub:" | tail -n +2 | tr -d ' :\n' | xxd -r -p | base64)"
echo "v=MCPv1; k=ecdsap384; p=${PUBLIC_KEY}" > mcp-registry-auth
```

A DNS login with this key carries a flag that the Ed25519 command omits, `--algorithm ecdsap384`, and runs after a TXT record with `k=ecdsap384` has propagated:

```bash
PRIVATE_KEY="$(openssl ec -in key.pem -noout -text | grep -A4 "priv:" | tail -n +2 | tr -d ' :\n')"
mcp-publisher login dns --algorithm ecdsap384 --domain "${MY_DOMAIN}" --private-key "${PRIVATE_KEY}"
```